"Zero-friction scope creep" is the term Anthropic's Founder's Playbook uses for a challenge that AI-native startups face at the MVP (minimum viable product) stage. The traditional check on scope creep was the real cost of engineering time, and the guide says it no longer exists in the same way when adding a feature takes an afternoon instead of a sprint. Each addition looks defensible and takes little effort with agentic coding, but as the product sprawls beyond its original boundaries the founder risks losing direction and momentum.